Priyanka runs the booking system for a small chain of veterinary clinics. She wants the system to turn the vets' rough appointment notes into tidy summaries by sending them to Claude from her own code. So far she has been piecing together how to do this from forum threads and a colleague's half-remembered tips, and the advice doesn't agree from one post to the next.

What she needs is the documentation for Anthropic's Claude API, the application programming interface through which software like hers works with Claude. Anthropic publishes that documentation on its Claude Docs site. To reach it, Priyanka can open the API overview page in her browser at this address:

https://docs.claude.com/en/api/overview

She bookmarks the page and checks each forum tip against Anthropic's own API documentation before using it in the booking system.